On her MacBook, Fatima starts Claude Code from inside a locked-down wrapper that her team uses for build tools. The sandbox does not start, and macOS reports:

```
sandbox_apply: Operation not permitted
```

She spends an hour checking file permissions on the project, with no result. Claude Code 2.1.333 (November 30, 2026) improved the error shown when macOS refuses to start Claude Code's sandbox with this message. The error now names the likely cause, which is another sandbox. That cause is likely, not certain, but it gives Fatima a first thing to check: whether another sandbox, such as her team's wrapper, is already in play. The improvement was to the wording of the error, so she still has to deal with the cause herself.